Which action is being requested, and which toolset does it come from? A Claude Messages API response that calls the browser use tool answers both in every `tool_use` block, and it ends with `stop_reason: "tool_use"`. Here is a block asking your application to read the page:

```json
{
  "type": "tool_use",
  "id": "toolu_01UvHU5cDyTZ2vXKf5wCkPqR",
  "name": "read_page",
  "toolset_name": "browser",
  "input": { "filter": "interactive" }
}
```

The action, called a member tool, appears in `name`, and the toolset marker is `"toolset_name": "browser"`.